**Q: My Claude Agent SDK app lets an agent loose on a codebase. Is there a built-in way to undo what it did to the files?**

Yes, it's called file checkpointing. During an agent session, the Claude Agent SDK tracks file modifications that go through three tools: Write, Edit and NotebookEdit. Once you turn the feature on, the SDK backs up each file before one of those tools changes it, and those backups let your app rewind files to any previous state. You enable it in the options (`enable_file_checkpointing=True` in Python, `enableFileCheckpointing: true` in TypeScript) and restore with `rewind_files()` or `rewindFiles()`. Tracking is tied to those three tools, so changes made by Bash commands alone or by subagents fall outside it.